# Decision Guide: When to Choose the Golden Hour Theme

Golden Hour is one of the themes in theme-factory, a skill in Anthropic's anthropics/skills repository on GitHub. Skills are folders of instructions, scripts and resources that Claude loads for specialized tasks. Three questions help to test whether this theme fits a project.

**Is the project among the listed uses?** The theme's "Best Used For" entry names five kinds of work:

- restaurant presentations
- hospitality brands
- fall campaigns
- cozy lifestyle content
- artisan products

A project of one of these kinds matches what Golden Hour is listed as best for.

**Does the intended mood fit?** The theme file, `skills/theme-factory/themes/golden-hour.md`, describes the palette as rich, warm and autumnal, and says that it creates an inviting and sophisticated atmosphere. A fall campaign lines up with the autumnal part of that description. A brief that asks for a cool or stark look asks for something other than what the description offers.

**Are the two leading colors acceptable?** Golden Hour gives the role of bold primary accent to Mustard Yellow, `#f4a900`. Terracotta, `#c1666b`, is its warm secondary color. Anyone who adopts the theme with its stated roles is choosing a yellow for the main accent and terracotta in second place, so both should suit the brand or product being presented.

Three yes answers mean that the project agrees with the theme's listed uses, its stated atmosphere and its primary and secondary colors.